The only IT administrator at an architecture studio looks after one older server that links project files to Claude.ai, and he has been asked to build a second one for timesheets. He wants to know what he should do for each.

Both are MCP (Model Context Protocol) servers, and the older one uses SSE (Server-Sent Events) as its transport. The draft SSE deprecation announcement in the GitHub repository anthropics/claude-ai-mcp, marked "Draft - needs comms review", lists two items under "Action Required":

- **New servers**: Use Streamable HTTP transport
- **Existing SSE servers**: Consider migrating to Streamable HTTP

The timesheet server should therefore use Streamable HTTP from the start. For the project-file server, the draft asks only that he consider migrating. It says SSE servers will continue to work but may see reduced session persistence and more frequent re-initialization over time.